When a Claude Code plugin adds a tool through a hook, or takes one away, the result holds for every agent as well as for the model. That scope was set in version 2.1.323 on November 12, 2026, and running `claude --version` shows which version is installed. The plugin hook that carries this behavior is called `tool.list`.